**Can a streamed request still end in a refusal with fallback middleware registered?**

*Our app streams responses through `client.beta.messages`, and we registered the Anthropic SDK's refusal-fallback middleware. There's an unused fallback model available, so can I delete the code that handles refusals?*

Keep that code. The refusal-fallback middleware normally resends a request to a fallback model when Claude declines it with `stop_reason: "refusal"`, but streaming is a special case. For a streaming request, the middleware may pass the refusal straight to your code and skip the resend.

Having a fallback model still untried doesn't rule this out, as the refusal can be returned even then. Your streaming handler should therefore continue to check for `stop_reason: "refusal"` and decide what the app does when that value arrives.